**Q: What metadata do my tools need before I submit an MCP app to the Claude connector directory? I have a mix of search tools and tools that write data.**

The directory checklist in the `build-mcp-app` skill (`mcp-server-dev` plugin, anthropics/claude-plugins-official) requires tool annotations on every tool. Each one sets `annotations.title`, plus whichever hints are relevant to what it does:

- `readOnlyHint: true` for fetch and search tools
- `destructiveHint` / `idempotentHint` for tools that write
- `openWorldHint: true` if the tool reaches an external system

Your search tools therefore need a title and `readOnlyHint: true`, while your write tools need a title and the relevant write hints. Any of them that reaches an external system also sets `openWorldHint: true`. The checklist counts annotations as a hard review criterion.